**How to run the evaluation for "Content policy enforcement with Claude"**

"Content policy enforcement with Claude" is a cookbook in Anthropic's anthropics/claude-cookbooks GitHub repository, in the folder `capabilities/content_moderation`. Its aim is to turn a written content policy into rules a program can enforce. It comes with an evaluation script, and these steps run it.

1. Install the two dependencies, `anthropic` and `python-dotenv`.
2. Make an `ANTHROPIC_API_KEY` available, because the evaluation needs one.
3. Start the script from `capabilities/content_moderation/`. The command gives the script's path relative to that folder.

```bash
pip install anthropic python-dotenv
# from capabilities/content_moderation/ (needs ANTHROPIC_API_KEY):
python evaluation/run_eval.py
```

**What happens on the first run.** The evaluation covers three domains, and they do not all get their rules in the same way. For the ad_creatives domain, the script uses a hand-written ruleset, `data/ad_creatives/rules.golden.json`. Claude compiles the other two domains the first time the evaluation runs, and the compiled output is cached under `evaluation/compiled/`.

**Where to look afterwards.** The script `evaluation/run_eval.py` writes its results to `evaluation/results.json`. That puts both kinds of generated output inside the `evaluation` folder: the cache for the two Claude-compiled domains is in `evaluation/compiled/`, and the outcome of the run is in `evaluation/results.json`. The hand-written ad_creatives ruleset is not generated by the run and sits with that domain's data, under `data/ad_creatives/`.